Two checks tell a developer whether letting customers pay for their own Claude API usage makes sense. First, are the product's users mostly Claude Platform customers with their own Claude organization? That determines fit. Second, does the developer's organization pay Anthropic directly, by invoiced billing or with prepaid credits? That's required. With a yes to both, the feature to look at is Linked billing, which is in beta.